An uptime dashboard is the reason a veterinary clinic chain's engineer wants to open port 8080 on the host that links its appointment server to claude.ai. The dashboard would poll one of the containers from another machine.

That container is `mcp-proxy`, the proxy in a Claude Enterprise MCP tunnel stack on Docker Compose, and it must stay unexposed. The proxy doesn't authenticate its caller, which means that any process able to reach it can reach the MCP servers behind it. An opened port would give other processes that path to the appointment server.

Three measures keep other processes away. The Compose file stays free of `ports` entries. No other container joins the Docker network that Compose creates, so attaching a monitoring container there is ruled out too. Finally, the clinic limits who can run processes on the host.